An investigational pharmacist receives a draft protocol for a trial whose product comes in vials that hold several doses. The draft says where to keep unopened vials but gives no guidance on how long a vial stays usable once staff have drawn from it.

The gap falls under Section 6.2.3, "Product Storage and Stability," of the NIH-FDA Phase 2 and 3 clinical trial protocol template bundled with the clinical-trial-protocol skill in Anthropic's anthropics/healthcare repository. That subsection asks for storage and stability requirements, such as protection from light, temperature and humidity, for the study intervention and for the control product. For studies that use multi-dose vials, it additionally asks for stability and expiration time after initial use, for example once the seal is broken. The pharmacist can send the draft back asking the authors to add that after-opening information.